The showtime lookup in a cinema chain's chat assistant is a Java class with a bare name and a field called `date`. Its Javadoc explains the expected format, but the developer needs that explanation to appear in the tool definition that goes to the Claude API.

With the Anthropic Java SDK, descriptions enter the tool's JSON schema through two annotations at two levels. `@JsonClassDescription` belongs on the class and says when and how to use the tool. `@JsonPropertyDescription` belongs on a parameter and describes it in detail.

```java
import com.fasterxml.jackson.annotation.JsonClassDescription;
import com.fasterxml.jackson.annotation.JsonPropertyDescription;

@JsonClassDescription("List showtimes. Use when a guest asks what is playing on a given day")
static class ListShowtimes {

    @JsonPropertyDescription("The day to search, e.g. Saturday")
    public String date;
}
```

Register the class with `.addTool(ListShowtimes.class)` on the builder of the beta `MessageCreateParams`, and the SDK derives the schema with both descriptions in it.